**`anthropic.ErrorCodeEnforcedSpendLimitReached` and `ErrorCode::EnforcedSpendLimitReached`**

`anthropic.ErrorCodeEnforcedSpendLimitReached` is a constant in the Claude API Go SDK, and `ErrorCode::EnforcedSpendLimitReached` is its Rust SDK equivalent. Both stand for the error code that marks a spend-cap 429 on the Messages API. Go defines one constant per error code and compares it with `ErrorCode()` on a `*anthropic.Error`. Rust keeps `ErrorCode` in `anthropic::error` and compares it in a match guard.

```go
apierr.ErrorCode() == anthropic.ErrorCodeEnforcedSpendLimitReached
```

```rust
CallError::Api(error) if error.error_code() == Some(&ErrorCode::EnforcedSpendLimitReached)
```